A marketing head wants to bring on a designer for ongoing projects and asks HR whether the person can be paid by invoice instead of through payroll. The details of the arrangement are still vague.

In Anthropic's employment-legal plugin (repository anthropics/claude-for-legal), the wage-hour-qa skill handles many pay questions itself but passes this one along. For "Can we classify this person as a contractor?", it routes to a separate skill when the facts are not already clear:

```
/employment-legal:worker-classification
```

The wage-hour-qa skill notes that the applicable classification test depends on jurisdiction and purpose, and it lists classification tests among the items Claude should verify as current. Since the designer's arrangement is unsettled, the condition for routing is met and the question goes to the worker-classification skill.